**Why new plugin versions arrive minutes into a Claude Code session**

A new plugin version can land on disk several minutes into an interactive Claude Code session instead of at launch. The clock starts only once the first message has been sent, and the wait that follows is random and lasts at most ten minutes. At the end of it, each marketplace with auto-update turned on is refreshed, and the installed plugins that came from those marketplaces are updated on disk. This delayed refresh is the plugin auto-update pass.